**Changing a live tunnel that Argo CD manages**

An online tutoring platform has an MCP tunnel for Claude Enterprise running from the Helm chart, with Argo CD syncing each commit automatically. Next week the network will force outbound traffic through an HTTP forward proxy, and the developer must prepare the stack.

Before editing, he turns off automated sync in Argo CD, and it stays off until he verifies the result. He then merges the proxy's address into `values.yaml` in two places, one for the setup component and one for the tunnel client:

```yaml
setup:
  extraEnv:
    - {name: HTTPS_PROXY, value: "http://proxy.example.corp:3128"}
tunnel:
  client:
    extraEnv:
      - {name: HTTPS_PROXY, value: "http://proxy.example.corp:3128"}
```

His file already has a `tunnel` key, so he adds the entry under it and doesn't create a second one. The address carries no credentials, because the pod spec and the Helm history store it.